"Accidental" is the label of Tier 1 among the causes that invalidate `thinking` blocks on Claude's preserved-thinking models, Claude Opus 5.5 included. One cause is a system prompt re-rendered with per-request content such as a date, a counter or live state. The other is drift introduced when messages make a round trip through an SDK or the app's domain model. Either way, the Claude API sees a conversation that differs from the one the block's `signature` recorded. The fix is to remove the edit, because nothing about the product needs it.